**Q: People in my office keep saying "context window" and "tokens" when they talk about Claude Desktop on Claude for Government. I nod along, but honestly, what do those words mean?**

The context window is the amount of a conversation that Claude can keep in view at one time. Its size is counted in tokens. A token is a small chunk of text, about one word or a part of a word, so token counts and word counts don't match exactly.

You will see sizes written in shorthand. In Claude Desktop on Claude for Government, "1M" means a window of about one million tokens, which some models offer, and "200K" means about 200,000 tokens. The larger the window, the more of the conversation Claude can hold in view at once.